With AWS credentials, a workspace can be put on a telemetry destination's list by letting curl sign the POST through its `--aws-sigv4` option:

```bash
curl https://aws-external-anthropic.$AWS_REGION.api.aws/v1/organizations/telemetry_destinations/$DESTINATION_ID/workspaces/$WORKSPACE_ID \
    -X POST \
    -H 'anthropic-version: 2026-10-21' \
    --aws-sigv4 "aws:amz:$AWS_REGION:aws-external-anthropic" \
    --user "$AWS_ACCESS_KEY_ID:$AWS_SECRET_ACCESS_KEY" \
    -H "x-amz-security-token: $AWS_SESSION_TOKEN" \
    -H "anthropic-workspace-id: $ANTHROPIC_AWS_WORKSPACE_ID"
```

The region appears in both the host name and the signing string, and the session token travels in `x-amz-security-token`. This is the Claude Platform on AWS form of the beta endpoint Add a Telemetry Destination Workspace.